**Splitting by length, layout or meaning**

A document headed for Retrieval Augmented Generation (RAG) can be cut into retrievable chunks by length, by layout or by meaning. Cutting it into strings of the same length is size-based chunking. Breaking it at headers, paragraphs or sections is structure-based chunking. Gathering related sentences or sections with natural language processing (NLP) techniques is semantic-based chunking. Claude Academy's "Claude with Amazon Bedrock" course presents these as the three main strategies.